# Practice problems: completing an MCP tunnel certificate option change

Each problem assumes a Claude Enterprise MCP tunnel on which a second install, using a new certificate option, replaces the first install.

**1. The second install has passed the setup page's tool call test. Order these actions: (a) add back hosts removed earlier, (b) raise the Helm replica count, (c) move added hosts, (d) remove the first install.**

The order is c, d, a, b. Action d is skipped if the first install was removed early, and action b is optional.

**2. An added Docker Compose host has been untouched since the second install came up. Whose certificate authority (CA) does it use?**

It still uses the first install's CA. After the tool call test passes, remove the host and add it again from the second install. Both operations use the host's own name and directory.

**3. One default Helm install is the tunnel's only deployment. Which `gateway.replicaCount` suits the second install, and must it stay there?**

Use `1`. The default install has two tunnel clients (pods and hosts both count), and all installs together should total at most three, or one can be refused. After the first install is removed, the count can go up to the first install's value, followed by applying the change.

**4. A colleague plans to set up the second install in the first install's directory and under its name, `mcp-tunnel`. What needs to change?**

Both choices. A new directory protects the first install's files from being overwritten. The second install also needs another install name, and that name goes into every step and command for it.